Unsure who the signed identity token should be addressed to, the builder of a chess-coaching app hedges. He lists his client ID and the token endpoint's full URL together as recipients, hoping that one will match.

Neither value is right, and listing two breaks a further rule. In Claude Platform OAuth (currently a beta that can change), the JWT that his identity provider signs for the app is the client assertion, and its `aud` claim holds exactly one audience. That audience isn't the client ID, and it isn't the full URL of whichever endpoint is being called. It is the **Expected audience** shown on the OAuth app's **Client authentication** tab. He should copy his own app's value from that tab. For an app whose setting is `https://auth.claude.com`, the claim reads:

```json
{ "aud": "https://auth.claude.com" }
```